While exploring how to rewrite the prompts of low-scoring AI agents automatically, in a session where Fable ran parallel agents, Claude reached a method that no one at the healthcare software company League had directed it toward. It went on to run a check showing that its method was identical to an already published prompt-evolution technique called GEPA. This account comes from League CEO Dan Galperin in a Q&A with Anthropic.